**Classic Zoom scopes for Clinical Notes**

Reading and updating Clinical Notes in Zoom each have a classic OAuth scope of their own. Reading corresponds to `clinical_note:read:admin`, and updating corresponds to `clinical_note:update:admin`. Anyone checking which APIs they cover will find none named in `classic-scopes.md`, the reference included with the Zoom plugin for Claude, which gives only the descriptions "Read Clinical Notes" and "Update Clinical Notes". The category that holds the pair is called Integration Healthcare.